An overnight market-research job stops at 3 a.m. after hitting the spending cap its developer set. Her retry script keeps sending "please continue" messages, and nothing moves. In Claude Managed Agents (beta), a session whose tracked list cost reaches its budget emits a `session.status_idle` event with `stop_reason.type` set to `budget_reached`. No event sent to the session resumes it from that pause, which is why her `user.message` retries fail to restart the work.

Two actions lift the pause: changing the budget to a value above the list cost already consumed, or removing the budget. After either one, the paused work resumes automatically, with no extra message required. A new amount has to exceed what was consumed, and budget amounts are in cents, so "500" means $5. Her script should check for `budget_reached`, stop retrying, and then either update the budget or ask someone to approve more spending.